Human judgment has a place in claude.ai Security posture alongside automatic checks. On most of the recommended settings and practices that the page lists as controls, a person can put on record where the organization stands. Even a control with its own automatic check can hold such a record, whether that check is passing or failing. The record is an attestation, and a tool reading it should treat it as a person's statement rather than a check result.